`idle`, as a status returned by `sessions.retrieve()` in Claude Managed Agents, shows that the session is no longer `running`, but it does not guarantee that the session can be removed. While a workflow run is open, `sessions.archive()` or `sessions.delete()` might answer with a 400 despite that status. Polling the status therefore covers only the short lag after a `session.status_idle` event. The client also has to ask the agent to stop its runs, or wait for each run to end, before making either call.